**The 400-Bundle limit in Claude Tag**

Once an organization holds 400 or more Claude Tag Bundles, an attempt to make another is answered with HTTP status 400. Below that count, the new Bundle starts empty: it grants no Plugins, repositories, credentials or domains, and it is not attached to anything. The beta Claude Tag API operation subject to this limit is Create Bundle:

```
POST /v1/organizations/claude_tag/bundles
```